**Stagehand: Browserbase and session types**

The Stagehand plugin, which gives Claude Code browser automation through natural language, is powered by Browserbase. It supports two ways of running a browser. One is local Chrome, and the other is a remote browser session, which the plugin's marketplace listing also calls remote mode. Remote mode runs via Browserbase, so a Stagehand user in Claude Code can work with either a local or a remote browser.